`session.status_idled`, `session.budget_reached`, and `session.status_terminated` are the webhooks that signal a Claude Managed Agents (beta) session needs attention.

- `session.status_idled` fires each time the session goes idle, for any reason. Waiting for approval is one example.
- `session.budget_reached` reports that the session reached a budget.
- `session.status_terminated` reports that the session terminated.

Verify the signature on each delivery you receive.